Autonomous agents can now act across systems, decide without manual human review, and run at scale. Anthropic and Google Cloud present this as the reason security and IT teams have two problems to solve: controlling which actions an agent may take, and tracing and auditing the actions it really took. Answering both in production is the stated aim of their on-demand technical session, "Claude on Google Cloud: Monitoring and Securing Agents at Scale".